Nadia answers support tickets for a subscription tea company, and two complaints repeat every week: boxes sent to a mistyped street number, and customers asking why their order has not shown up. She wants a faster way to check both.

The EasyPost plugin in the Claude marketplace has tools aimed at each. For addresses it lists `create_and_verify_address` and `get_address`. For tracking it lists `create_tracker` and `get_tracker`. Once the company's EasyPost account is connected, Nadia can ask Claude to check delivery status on a late box while she writes her reply, since the plugin's listing says users can see where their packages are without leaving the conversation. The address tools are there for the typo problem, before a box goes out.